**The `system.message` initial event**

`system.message`, in a deployment's `initial_events` (`POST /v1/deployments`, Claude API beta Managed Agents), supplies text-only privileged context for the accompanying turn and all later turns. It is appended as a `role: "system"` turn and does not replace the top-level system prompt. A request may hold at most one, as the final event, immediately after the `user.message`, `user.tool_result` or `user.custom_tool_result` it accompanies. Only models that accept mid-conversation system messages support it.

```json
"initial_events": [
  {"type": "user.message", "content": [{"type": "text", "text": "Review the draft."}]},
  {"type": "system.message", "content": [{"type": "text", "text": "Keep replies brief."}]}
]
```